# Three design choices in the dcf-model skill, compared

The dcf-model skill in Anthropic's anthropics/financial-services repository tells Claude how to build discounted cash flow models in Excel. At three points it names a preferred method, a rejected alternative and its reason.

| Decision | Preferred | Rejected | The skill's reason |
|---|---|---|---|
| Switching scenarios | A consolidation column of INDEX formulas | IF statements embedded in each projection formula | Cleaner, and much easier to audit which assumptions are in use |
| Sensitivity tables | Simple grids of regular formulas written with openpyxl | Excel's Data Table feature | Data Table needs manual intervention and cannot be automated via openpyxl |
| Build order | Headers first, formulas afterwards | Formulas first, headers afterwards | Adding headers later breaks formulas |

**Scenario switching.** A case selector cell such as `$B$6` holds 1 (Bear), 2 (Base) or 3 (Bull). A consolidation column, usually the next column to the right of the scenario blocks, uses that number to fetch the chosen case's value, and the revenue line refers only to the consolidated cell:

```
=INDEX([Bear FY1 growth]:[Bull FY1 growth], 1, $B$6)
=D29*(1+$E$10)
```

In the second formula, D29 holds last year's revenue and `$E$10` holds the INDEX formula for FY1 growth.

**Sensitivity tables.** openpyxl is the Python library used to write standalone .xlsx files. Ordinary formulas written through it satisfy the skill's requirement that the tables work as soon as the model is opened, with nothing left for the user to do by hand.

**Build order.** The full sequence runs from headers and labels, to section dividers and blank rows, to formulas written against the locked row positions, with testing immediately after each formula is created. The skill's analogy is a building whose foundation is poured before its walls go up.